Registering per-user credentials for Claude Managed Agents sessions relies on vaults, and no choice of model takes vaults out of beta: the status is the same on every model. Requests that use the feature therefore have to opt in with a beta header. The value to send is the one for Managed Agents:

```
managed-agents-2026-04-01
```